Claude Tag spend limits apply per organization and per channel, never per user. Work in Slack channels and group DMs bills to the organization's usage balance. The one built-in per-person limit covers one-to-one DMs from people who haven't connected a Claude account. Billing back by user is a separate matter and is possible on an Enterprise plan, through the Analytics API's cost endpoint grouped by `claude_tag_user_id`.